A request to create a Claude Managed Agents session with `async_tools` enabled can be refused for three reasons: a model lacks support for async tools, the caller isn't offered them, or they aren't offered for that session's configuration. The response is then a 400 whose `error.details.error_code` is `"async_tools_unsupported"`. Repeating the create request with the field removed is the fix, and the agent in that session waits for its tool results before doing anything else.